When a response from Claude Opus 4.8 must run past the 128K tokens allowed on the synchronous Messages API, the Message Batches API offers a ceiling of 300k output tokens as a beta. The higher limit also covers Claude Opus 4.6, 4.7, 5 and 5.5, Claude Sonnet 4.6, 5 and 5.5, and Claude Haiku 5.5. It is enabled on batch requests with this beta header:

```
output-300k-2026-03-24
```